Send is a Claude marketplace plugin for publishing HTML created in Claude as a link, and its listing describes a range of things users can craft with it: docs, slides, proposals, presentations, visuals, explainers and diagrams. The listing adds that users can bring PowerPoint (PPT) and PDF artifacts "to life" without having to manage hosting on Netlify, Vercel or S3.